To prove that a bug in a pull request is real, one Claude Managed Agents cookbook relies on a custom tool, and it is the developer's code that responds to that tool with a clean test run. Developers who work with the Agent SDK will find the counterpart in `pr_review_crew.ipynb`, while the complete app sits under `pr-review-crew` in `anthropics/claude-quickstarts`. The Managed Agents notebook itself is `CMA_review_pull_requests.ipynb`.